**Managed `permissions.defaultMode` in Claude Code**

`permissions.defaultMode`, when deployed in Claude Code managed settings, only sets the default permission mode. Developers can change it with `--permission-mode`, with `--dangerously-skip-permissions`, or by pressing `Shift+Tab` during a session. An administrator who needs to limit the choice deploys a key that blocks one mode. For example, `permissions.disableBypassPermissionsMode` turns off `bypassPermissions` mode:

```json
{
  "permissions": {
    "disableBypassPermissionsMode": "disable"
  }
}
```